**Error bars too wide: new `vN/` folder for the extra runs?**

*I need more repeats to judge whether v5 of my Claude app really beats the starting point. I assumed every eval run needs its own round directory.*

It doesn't. Extra reps (repeat runs of the cases) are appended to v5's existing `results.jsonl`. Add reps to the baseline's `results.jsonl` as well, so the two are compared fairly. Then rebuild the report, which recalculates from whatever rows the files contain, giving you the tighter interval without any new round directory. Wait for the runner to exit before rebuilding, because a report built mid-run shows scores from only the cases finished so far.